**Saving chat room for messages and files when using connectors**

If space for your own messages and files matters most, Claude can hold off on connector tools (the actions it performs in outside services such as a calendar) and look one up once a request requires it. That lookup means an additional step may come before the work itself. On claude.ai or in the Claude desktop app, you get this behavior by opening **Settings > Capabilities** and setting **Connectors in new chats** to **Only when a chat needs them**.